When a model that worked a moment ago suddenly stops in Claude Desktop on Claude for Government, it may have been taken out of the seat tier your organization assigned to you. Removal cuts off the model immediately. The app can report this by saying the model isn't available to you or by displaying **Access denied**. Recovery takes two steps: refresh the model picker by fully quitting and reopening the app, and then select a different model.